**Q: My understanding is that having Claude call tools from code always makes an agent much faster and slashes the number of API calls. That's what the Cookbook benchmark showed, right?**

Not in that benchmark. The comparison table in the Claude Cookbook's Programmatic Tool Calling (PTC) tutorial of November 24, 2025, which used `claude-sonnet-4-6`, showed almost no change in elapsed time: 35.38 seconds with traditional tool calling and 34.88 seconds with PTC, a 1.4% reduction. Both approaches were listed at 4 API calls. The measured gain was mainly in tokens, which fell from 110,473 to 15,919. PTC, in which Claude writes code that calls tools in the code execution environment, is meant to cut latency across multiple tool calls, but this particular expense analysis demonstrated token savings far more than speed.